**create-social-ad (Descript plugin for Claude)**

`create-social-ad` is included in the Descript plugin for Claude and makes a 15 to 60 second ad or promo for Reels, TikTok, Shorts, or LinkedIn. Its raw material is the user's own footage, product shots, or testimonials. According to the Claude marketplace listing, it writes the hook and on-screen text, then cuts the ad.